The launch-your-agent interview guide offers two mappings for a draft that lives inside another system, such as a PR, ticket, email draft or CRM note. One is an MCP write tool gated with `always_ask`, a Claude Managed Agents permission policy, in v0 (the agent's first version). The other is output that is draft text only. For anything a human must review before it goes anywhere, the guide keeps the agent draft-only and places the review step in the founder's own interface.